**A Claude Code stream stops producing parsed events**

Whichever provider Claude Code connects to, a streaming response that yields no parseable response events gets aborted, by default after 300 seconds. Incoming bytes can postpone that for a limited period on non-Bedrock connections that the byte-level watchdog also monitors. Coverage includes Google Cloud's Agent Platform and Microsoft Foundry, where the byte-level watchdog and first-byte deadline don't run. The timer responsible is the event-level watchdog.